Some servers rely on a private certificate authority (CA) that needs a cross-certificate from a loop, meaning system cross-certificates that certify one another. To have Claude Code retain such certificates, version 2.1.316 (October 31, 2026) introduced a dedicated variable. It is named `CLAUDE_CODE_DISABLE_LOOPED_CROSS_CERT_DROP`.